**A 200 on a confirmation isn't proof of execution**

Your client confirms a tool call from a dynamic workflow run's thread in a Claude Managed Agents session (beta) and gets 200 back. The tool may still never have run, since a confirmation arriving too late receives 200 as well. A late tool result, by contrast, can be rejected with a 400. Both outcomes share a cause. Once the run is done with that thread, or the run has ended, any call from the thread still pending on the client gets no server-written result and is void.